A bot that joins with audio connected, unmuted and without local video is what the Zoom Video SDK Linux example in the Zoom plugin (anthropics/knowledge-work-plugins) configures. It sets `audioOption.connect = true`, `audioOption.mute = false` and `videoOption.localVideoOn = false`, along with `sessionName`, `userName` and a JWT `token`. When running headless, it fills `virtualAudioSpeaker` ahead of `joinSession`. All of these are fields on one structure passed to the join call, `ZoomVideoSDKSessionContext`.